**Which directory should I be in to rotate the tunnel token or renew the cert?**

Change into `mcp-tunnel/`, the deployment directory created during install. Upgrade commands for a Docker Compose deployment of Claude Platform MCP tunnels (research preview), meaning tunnel token rotation and server certificate renewal, are all run from inside it. That directory holds `docker-compose.yaml` along with `config/` and `data/`, and the commands use relative paths such as `data/tunnel-token`, `data/tls.crt` and `data/ca.key`. Renewing the certificate on a deployment with programmatic access, for example, starts like this:

```bash
cd mcp-tunnel
docker compose run --rm setup renew-cert --output=dir:/data
```

The manual flow's `openssl` renewal commands run from the same place.